**Why deleting a Skill took its versions too**

A developer upgrades to Claude's Python SDK 1.2.0, deletes a Skill through the beta client, and sees all of its versions go with it. The same behavior came to TypeScript 0.122.0, Go 1.68.0, Java 2.59.0, Ruby 1.67.0, and C# 12.44.0 on August 27, 2026. These releases stopped sending `skills-2025-10-02`, so the beta client's responses matched `client.skills`, while requests still carrying that header get beta shapes. The call with the wider effect is `client.beta.skills.delete()`.